# Troubleshooting: usage limits on Standard and Premium seats in Claude Enterprise

These entries apply to legacy seat-based Claude Enterprise plans, where each member holds either a Standard seat or a Premium seat with higher usage limits.

**"I can't find whether my seat is Standard or Premium."**
Members below Admin can't see their own seat type anywhere in Claude. Seat types are listed in the **Tier** column of **Organization settings > Members**, which only Admins and above can view. Ask an Owner or Admin in your organization.

**"A team member keeps reaching their seat's usage limits."**
There are two remedies. An Owner can enable usage credits, which let team members keep working after they reach their seat's limits. If the person is on Standard, an Admin can also move them to Premium: in **Organization settings > Members**, find the member, click the **Tier** dropdown and select "Premium." The reverse change, to "Standard," reduces their limits.

**"Premium isn't listed in the Tier dropdown."**
The dropdown lists only the seat types the plan already owns. If the organization has no Premium seats, one must be purchased first. Of the built-in roles, only Owners and Primary Owners can purchase seats; a member with a custom role whose Billing permission is "Can manage" can too.

**"Selecting Premium asks me to purchase a seat."**
The plan includes Premium seats, but all of them are already assigned. Reassigning one more user to Premium therefore prompts the purchase of an additional seat.